**Q: Need to stop my App Attest app from reaching the Claude API. Steps? And do tokens already on devices keep working?**

Revoke the app integration, the record that registers your iOS or macOS app. Its outstanding tokens are revoked as well, and devices can no longer request new ones.

1. Open the App integrations page in the Claude Console (`platform.claude.com/keys/app-integrations`).
2. Find the integration's row.
3. Open the three-dot **More actions** menu at the end of the row, select **Revoke**, and confirm.

This is meant for a compromised or retired app. Revocation is permanent and covers every bundle ID in the integration. Getting access back means creating a new integration and updating the app with its client ID.